`/ux-copy` is the UX writing command in the Design plugin for Claude Cowork. It either writes new UX copy or reviews existing copy. The text it handles includes microcopy, error messages, empty states and CTAs (calls to action). It ships alongside `/design-system`, which handles auditing, documenting and extending a design system. Because `/ux-copy` is part of the plugin, it may be unavailable where an admin manages plugins and has not yet made Design available.